# Worked example: an Agent Skill that checks Go code

A developer wants an Agent Skill that has an agent run `goimports` and `golangci-lint` on a Go project. A skill can supply shell commands in two forms: a one-off command that references an existing package directly in `SKILL.md` (the skill's instruction file), or a reusable executable script bundled in `scripts/`.

**Picking the form.** Both tools already exist as Go packages, and each call is short. One-off commands work well for invoking a tool with a few flags, so the developer creates no `scripts/` directory.

**Picking the runner.** `go run` compiles and runs Go packages directly. It is built into the `go` command, so nothing else has to be installed.

**Writing the versions.** A `go run` command should either pin a version or use `@latest`, so that it is explicit. The developer pins, because pinned versions keep a command behaving the same over time.

````markdown
Requires Go.

## Workflow

1. Run goimports:
   ```bash
   go run golang.org/x/tools/cmd/goimports@v0.28.0 .
   ```

2. Run the linter:
   ```bash
   go run github.com/golangci/golangci-lint/cmd/golangci-lint@v1.62.0 run
   ```
````

**Stating the prerequisite.** The opening line is there because a skill should state what it needs rather than assume that the agent's environment provides it. A skill built on Node.js would write something like "Requires Node.js 18+". For a runtime-level requirement such as Go itself, the developer also uses the `compatibility` frontmatter field of `SKILL.md`.

**A later change.** Suppose the lint step expands into a long command that is hard to get right on the first try. The developer would then move it into a tested script in `scripts/`, which is more reliable for a command of that complexity, and have the workflow step run the script.